**Looking up the server's Deployment name on Kubernetes**

An engineer at a game studio inherits a cluster that hosts the studio's bug-triage agents. The runbook has a hand-typed name for the server workload, and he isn't sure that it is still right.

For self-hosted Claude Managed Agents on Kubernetes, the name can be looked up by label. This command finds the server's Deployment in the `cma-server` namespace through the label `anthropic.com/role=server` and stores its name in a shell variable:

```bash
server=$(kubectl -n cma-server get deployment -l anthropic.com/role=server -o jsonpath='{.items[*].metadata.name}')
echo "$server"
```

If `echo` prints nothing, he should check that `kubectl` points to the right cluster. Later troubleshooting commands build Job names from `$server`, such as `job/$server-migrate` for the database migration, so he keeps working in the same terminal.